**What to send back on the next request**

A chat backend might save only the visible text of each reply and rebuild the conversation from that. When migrating such a backend to current Claude models, such as Claude 4.6 and later, change it to retain the whole assistant turn in the form the Claude API delivered, thinking blocks and all, and add it after the previous messages without alteration. A conversation that only ever grows at the end in this way is called append-only history.